**My Claude chat pulled data through an MCP integration. If I share the chat, do viewers get to see the raw tool output?**

They don't. When you share a Claude chat that uses MCP (Model Context Protocol) integrations, the raw data that came back from the MCP tool calls stays hidden in the shared snapshot. The underlying tool call data remains private and isn't part of what viewers can open.

Keep in mind that the snapshot does contain the chat's messages sent before you shared it. The protection covers the raw tool call data, so read through the conversation itself before you send the link.